**Our team just got set up on Claude Platform on AWS, and we'd love to have Claude fill out web forms and click through sites. What models are we choosing from?**

The feature you want is the browser use tool: Claude issues calls such as `navigate` and `left_click`, and your application executes them in its own browser. On Claude Platform on AWS it works through the Messages API with eleven models. The Fable options are Claude Fable 5.2, Claude Fable 5.1 and Claude Fable 5. Four Opus versions qualify: Claude Opus 5.6, Claude Opus 5.5, Claude Opus 5 and Claude Opus 4.8. You can also use Claude Sonnet 5.6, Claude Sonnet 5.5, Claude Sonnet 5 or Claude Haiku 5.5. Enable it by adding a `browser_toolset_20260801` entry to `tools`.